**Q: I'm adapting the Zoho Desk part of the business-pulse skill from Anthropic's Small Business plugin. Which calls does it make, what gets flagged, and how do I ask for extra ticket fields?**

With Zoho Desk connected, the business-pulse skill uses `getTickets`, passing `status`, `priority` and `sortBy=recentThread`, or `getTicketsMetrics`. It counts open tickets and flags two kinds by name: any ticket unresolved for more than 48 hours, and any ticket with priority High. For extra fields, use the `fields` parameter. Zoho Desk's `getTickets` rejects an `include` parameter, so a request built with `include` will not be accepted.